**Can I assume the `connectTimeout` value in Zoom's Probe SDK docs matches the one in the sample?**

No. The Zoom Probe SDK docs and the `zoom/probesdk-web` sample show different `connectTimeout` defaults in their code snippets. This finding comes from the Probe SDK validation notes in the partner-built Zoom plugin for Claude, found in the anthropics/knowledge-work-plugins repository, where it is listed as "Timeout example variance" among the contradictions and drift indicators. A snippet copied from the docs and one copied from the sample may therefore carry different timeout values, so check which value your code picked up.